# Runbook: key details have arrived from an EFS customer

Use this runbook on Claude Platform when a customer with Enterprise Frontier Safeguards (EFS) returns the details of an encryption key they created. You need the Organization Admin role and access to customer-managed keys. During the beta, talk to your Anthropic account team before registering a customer's key.

**1. Establish whose cloud account it is.** Compare the AWS account, Google Cloud project or Azure tenant in the returned values against your records, or ask a contact you already trust. This check falls to you because Anthropic doesn't verify key ownership, and whoever owns the key controls how the customer's data is encrypted.

**2. Try the Claude Console route, if you work there.** On the Data retention page, follow **Add key** under **Encryption keys** and select **Use this key exclusively for one of your customers**. When that checkbox is missing, close the dialog box and continue with the Admin API.

**3. On the Admin API route, screen the characters.** The `ant` CLI reads a value like `@.env` as a file name and sends what the file contains. Allow letters, digits, `:`, `/`, `.`, `-` and `_`, and refuse everything else. In Python:

```python
import re

ALLOWED = re.compile(r"[A-Za-z0-9:/._-]+")

def check_key_value(value: str) -> str:
    if not ALLOWED.fullmatch(value):
        raise ValueError("unexpected character in key value")
    return value
```

**4. Create and validate the external key.** Follow the usual Admin API steps and also set `user_profile_id` to the customer's user profile ID. The field is `userProfileId` in Java, `userProfileID` in PHP, and `UserProfileID` in C# and Go.

**5. Stop there.** Do not run the attach step. The key is supplied later, when the customer's linked workspace is created.